To decide what to do with an incoming Zoom Chatbot API webhook, a handler should use two things: the type of the event and the action values. A fast response is also expected, with heavy work done asynchronously if that is needed. Both recommendations appear in the handler checklist of the Zoom plugin's Team Chat webhook events reference, which Anthropic's knowledge-work-plugins repository hosts as part of a partner-built plugin for Claude.